**I have three drafts of an agreement. Am I right that Litera in Claude can only compare two versions at a time?**

No, the Litera connector accepts two or more document versions, so three drafts fit. You upload the versions and ask Claude to compare them. What comes back is a redline, a marked-up view of the changes, together with a link for reviewing it in the Litera viewer. One licensing condition applies: comparisons require a Practice of Law Pro or Advanced license from Litera. That is in addition to the connector's general requirements, which include a Litera Platform account and a tenant administrator who has enabled the connector.